Explicit permission from the user, given through macOS security prompts, is required before Claude can access Microsoft Word with one of the extensions in the Claude plugin marketplace. The extension in question operates Word using AppleScript automation on macOS, which lets Claude create, edit, format and manage documents once access is allowed. Its name is Word (By Anthropic).